An incident response manager wants to know who decides what happens next when an AI vendor's protective check goes off: the vendor or the customer. Uber's experience with Anthropic's Enterprise Frontier Safeguards gives one account. Philip Martin, Uber's Chief Information Security Officer, said in an interview Anthropic published on October 13, 2026 that the safeguards give Uber control of three things: its data, the risk mitigation, and the actions Uber decides to take after a safeguard is triggered. He recalled that when Anthropic's team walked Uber through the design, it was clear Uber's feedback had been heard. "You put us in the driver's seat," he said. Martin also said he thinks Uber and Anthropic share a responsibility to make sure these models are used safely and effectively in the world.